To judge up to what date a Claude model's knowledge can be counted on most, look for the point through which that knowledge is most extensive and reliable; this is the reliable knowledge cutoff. A different question, how broad a range of data was used, is answered by the training data cutoff. Further detail on each of the two dates is published in Anthropic's Transparency Hub.